At a trial site, a sub-investigator sees a participant with a new rash and believes the study drug had nothing to do with it. He is not even sure the finding counts as an event, and he wonders whether he can leave it out.

A protocol that follows the NIH/FDA clinical trial protocol template in the clinical-trial-protocol skill (Anthropic's anthropics/healthcare repository) gives him no ground to omit it. Under 8.3.3.2, the clinician's assessment of how an adverse event (AE) relates to the study intervention, whether drug, biologic or device, is part of the documentation process, "but it is not a factor in determining what is or is not reported in the study." His view that the rash is unrelated gets documented, and it does not filter reporting. His uncertainty is covered too: if there is any doubt whether a clinical observation is an AE, the event should be reported.